Neither an API key nor the `ant auth login` browser sign-in is what the `ant` CLI uses to reach Claude Models on Google Cloud (Anthropic managed). Two IDs identify the target: the project, set through `ANTHROPIC_GOOGLE_CLOUD_PROJECT` or `--google-cloud-project`, and the workspace, set through `ANTHROPIC_GOOGLE_CLOUD_WORKSPACE_ID` or `--google-cloud-workspace-id`. Authentication on this platform comes from Google Application Default Credentials.